**Need an official Zoom starter repo for server-to-server auth, ideally Python. What does the Zoom plugin point to?**

For Python, look at `server-to-server-python-sample` (https://github.com/zoom/server-to-server-python-sample). The `build-zoom-rest-api-app` skill in the partner-built Zoom plugin of anthropics/knowledge-work-plugins lists it as the Python S2S (Server-to-Server OAuth) sample among repositories it labels official, by Zoom. Two more entries deal with S2S: `server-to-server-oauth-starter-api` is the S2S OAuth starter, and `server-to-server-oauth-token` is the S2S token repository. The skill also names `oauth-sample-app` as the OAuth sample and `user-level-oauth-starter` for User OAuth. Each of the five is hosted under github.com/zoom.